**Updates take a `precondition` object for hash checks. Same thing for deletes?**

Deletes use a different parameter. In Claude Managed Agents memory stores (public beta), `memories.update` guards against concurrent writers with `precondition={"type": "content_sha256", "content_sha256": mem.content_sha256}`, while `memories.delete` becomes conditional when you pass `expected_content_sha256`. Supply the content hash you saw when you read the memory, so the delete is tied to that content. Using the Python SDK, with `store` as your memory store and `memory_id` as a `mem_...` ID:

```python
mem = client.beta.memory_stores.memories.retrieve(memory_id, memory_store_id=store.id)

client.beta.memory_stores.memories.delete(
    mem.id,
    memory_store_id=store.id,
    expected_content_sha256=mem.content_sha256,
)
```

Leaving the parameter out gives the ordinary delete by memory ID and store ID.